**`pluginMarketplaces.retrieve`, `update` and `list` in the Anthropic TypeScript SDK**

`client.beta.organization.pluginMarketplaces` is the beta resource for an organization's plugin marketplaces. `retrieve(marketplaceID, { ...params })` sends GET /v1/organizations/plugin_marketplaces/{marketplace_id}, and `update(marketplaceID, { ...params })` sends POST to the same path; each returns a `BetaPluginMarketplace`. `list({ ...params })` sends GET /v1/organizations/plugin_marketplaces and returns a `BetaPluginMarketplacesPageCursor`.

```ts
await client.beta.organization.pluginMarketplaces.retrieve(marketplaceID, { ...params });
await client.beta.organization.pluginMarketplaces.update(marketplaceID, { ...params });
await client.beta.organization.pluginMarketplaces.list({ ...params });
```